Arguments passed to a Model Context Protocol (MCP) tool are always objects, so the schema describing them must still declare `type: "object"`. What SEP-2106 (created 2026-01-06, Final) relaxes is everything around that declaration: a tool author may add any other JSON Schema properties next to it. The field governed by this rule is the tool's `inputSchema`. Because the proposal is preserved as a historical record, current requirements come from the MCP specification and its changelog.